**Where to find Nextflow setup steps in the bio-research plugin**

A life science researcher preparing a machine to run Nextflow pipelines needs Nextflow itself, Docker or (on high-performance computing, HPC, systems) Singularity, possibly the optional nf-core tools, a way to confirm that everything works, and remedies for common issues. All six topics are collected in one file, `references/installation.md`, inside the nextflow-development skill. That skill ships with Anthropic's bio-research plugin in the anthropics/knowledge-work-plugins repository on GitHub.